A circuit-board design firm uses a self-hosted environment for its Claude agents. The engineer who writes the runbook needs two entries: how to keep queued work moving, and how to look at or halt it. She had planned to script both with raw HTTP calls.

The Anthropic CLI (`ant`) has commands that drive and monitor the work queue of a self-hosted environment. `ant beta:worker` offers the actions `poll` and `run`, and `ant beta:environments:work` offers `stats` and `stop`. Appending `--help` shows the flags each one takes:

```sh
ant beta:worker poll --help
ant beta:worker run --help
ant beta:environments:work stats --help
ant beta:environments:work stop --help
```

All four sit under the `beta:` prefix, so they are beta commands and `ant` sends the matching `anthropic-beta` header without being asked.